**Q: I named my plugin marketplace `claude.code.plugins`, with dots, so it isn't identical to the reserved name. Why won't Claude Code add it?**

Claude Code refuses a marketplace name that it treats as another spelling of a reserved name, even when the name isn't itself reserved. The dotted form counts as a spelling of `claude-code-plugins`, so adding the marketplace (the catalog you install plugins from) fails with:

```text
Failed to add marketplace: "claude.code.plugins" is another spelling of "claude-code-plugins", a reserved marketplace name.
```

Rename the marketplace to a name that doesn't spell a reserved name, then add it again. If a marketplace is already registered under such a spelling, its entry stops loading.